Resource names in Claude Platform's Workload Identity Federation (WIF) follow three constraints, which apply alike to service accounts, federation issuers and federation rules. The `name` must match `^[a-z0-9-]+$`, so it consists of lowercase letters, digits and hyphens. Its length must fall between 1 and 255 characters. It must also be unique in the organization among resources of its type. Names such as `inference-worker`, `github-actions` and `gha-deploy` fit the pattern.